Reading a child organization's Connector with a parent-wide key is possible on the Claude API's Get Connector endpoint. The key must have the `read:org_audit` or `read:compliance_org_data` scope and must have been created for all of the parent organization's linked organizations. The child is then selected with the optional `organization_id` query parameter on `GET /v1/organizations/connectors/{connector_id}`. Keys outside that description are limited to their own organization's ID and get a 404 for a different one. The beta Connectors API serves only Claude Enterprise, excluding HIPAA-readiness-enabled and Claude Platform (Claude Console) organizations.